Marguerite runs software training at an architecture practice. In her first-day session she wants new staff to see the connection screen in PowerPoint, so she can explain which cloud they are using, but the Claude Office add-in opens directly into a chat.

That is the default. When all fields for a provider are set in the add-in's configuration, users skip the connection form and land straight in chat. Setting `auto_connect=0` in the manifest makes them see the form first. It is already filled in, so connecting takes one click.

Her IT colleague adds the key when building the manifest with the claude-for-msft-365-install plugin's script, here for Vertex, with `...` standing for the remaining keys:

```bash
node "${CLAUDE_PLUGIN_ROOT}/scripts/build-manifest.mjs" office manifest.xml \
  gcp_project_id=<value> \
  gcp_region=<value> \
  auto_connect=0 \
  ...
```